The `output-300k-2026-03-24` beta header covers nine Claude models on the Message Batches API, letting each produce up to 300k output tokens. The Opus models are Claude Opus 5.5, Claude Opus 5, Claude Opus 4.8, Claude Opus 4.7 and Claude Opus 4.6. The Sonnet models are Claude Sonnet 5.5, Claude Sonnet 5 and Claude Sonnet 4.6. Claude Haiku 5.5 completes the list.